An internal tools engineer at a logistics firm, Amara, has a pile of how-to documents and helper scripts for her agent. She cannot decide what the model should see immediately and what should wait until later.

Agent Skills, the open standard for skill directories containing a `SKILL.md` file, settles this with progressive disclosure. That is the three-tier loading strategy which every skills-compatible agent follows:

- Tier 1 is the catalog: each skill's name and description, loaded at session start.
- Tier 2 is the instructions: the full `SKILL.md` body, loaded when the skill is activated.
- Tier 3 is the resources: scripts, references and assets, loaded when the instructions reference them.

Amara builds her agent in that order. The model first learns which skills exist, then loads the instructions of a relevant one, and finally pulls in individual supporting files as needed.